**`behavesAs` for gateway routing aliases**

`behavesAs` is a field on an `inferenceModels` entry in Claude Desktop on third-party (3P), and it requires Claude Desktop 4.29.0 or later. It is for LLM gateways that serve Claude models under routing aliases: the administrator lists each alias in `inferenceModels` and sets `behavesAs` to the ID of the Claude model that the alias routes to, such as `claude-sonnet-5`. When the alias contains no model version, users get that model's **Effort** control, and sessions assume that model's context window.